Add Federation Rule Workspace, the Claude API endpoint at `POST /v1/organizations/federation_rules/{federation_rule_id}/workspaces`, does not check workspace membership when it enables a workload identity federation rule. The rule's target service account may not yet be a member of the workspace at that moment. Membership matters later: token exchange into that workspace is rejected unless the target service account is a member. The default workspace is a special case, because the target is implicitly a member of it.